Long-running agents that get better across sessions and pass their lessons to one another are the subject of the internal benchmarks that Anthropic says it optimizes its agent memory layer against. The company calls the layer "intelligence-optimized" and says that it balances performance with flexibility. This built-in layer is the memory feature of Claude Managed Agents.